**Planning a rollback path: we move live chats from `claude-opus-5-5` to `claude-fable-5-2`, and if we dislike the results we move them back. Is that round trip lossless?**

Only the first leg is. Claude Fable 5.2 reads Claude Opus 5.5's thinking blocks, so a chat moving up keeps its earlier reasoning. On the way back, Claude Opus 5.5 can't read what Claude Fable 5.2 thought. The API removes those blocks before Claude Opus 5.5 receives the request, and you aren't billed for them. Nothing fails: the request succeeds, and the text and tool calls remain in the conversation. Turns after the rollback simply run without Claude Fable 5.2's reasoning. Expect higher cost and latency on the first turn after that switch.